**`startupTimeout` in a Claude Code plugin's `lspServers` config**

`startupTimeout` is an optional field of a language server config under `lspServers` in a Claude Code plugin. Its value is a positive integer giving the milliseconds to wait for the server to answer the initialize request. With the field set, Claude Code stops a server that takes longer than that. With the field unset, Claude Code waits until the server answers. This example allows 30 seconds:

```json
"go": {
  "command": "gopls",
  "extensionToLanguage": { ".go": "go" },
  "startupTimeout": 30000
}
```